**`BetaWebhook<Resource><Event>EventData` naming pattern**

`BetaWebhook<Resource><Event>EventData` is the pattern that names the event data types of the Claude API beta webhooks, the objects that can appear in a payload's `data` field. The resource and event parts of the type name correspond to its `type` value.

| Data type | `type` value |
|---|---|
| `BetaWebhookAgentArchivedEventData` | `"agent.archived"` |
| `BetaWebhookDeploymentRunFailedEventData` | `"deployment_run.failed"` |
| `BetaWebhookSessionRequiresActionEventData` | `"session.requires_action"` |